While reading the logs of her new research agent, a backend developer notices something she never asked for. Before searching or opening any document, the agent lists a notes folder, even when that folder holds nothing. She wonders whether her prompt has a bug.

This is the protocol of the Claude API's memory tool, `memory_20250818`, a client-side tool through which Claude stores files that outlast a session. The API auto-injects a system prompt that says "always view your memory directory before doing anything else."

The Claude Cookbook context engineering notebook (March 20, 2026) recorded the same opening. In its first session, and again in a follow-up session given an empty directory, the agent's turn 1 action was `view /memories`, ahead of every search and file read. Her backend therefore has to answer that call when nothing is saved yet. The notebook's Python handler returns "(empty directory)" for a directory without entries.